Finance analyst Oluwaseun is preparing a board report and keeps finding slightly different revenue figures in different spreadsheets. His data team tells him the official definitions are kept in their dbt project, and he wants to reach them from Claude.

The dbt plugin for Claude lets users query metrics from the dbt semantic layer, and its marketplace listing names seven metric and dimension tools:

```
list_metrics
query_metrics
get_metrics_compiled_sql
list_saved_queries
get_dimensions
get_dimension_values
get_entities
```

Judging by their names, `list_metrics` and `query_metrics` concern finding and querying metrics, `get_metrics_compiled_sql` concerns the SQL behind them, and `list_saved_queries` concerns saved queries. The remaining three, `get_dimensions`, `get_dimension_values` and `get_entities`, concern dimensions, their values and entities. Oluwaseun can find the plugin at claude.com/marketplace/plugins/dbt.